**`cache_control`, `strict`, `defer_loading` and `allowed_callers`**

These four names are optional properties of a tool definition in the Claude API. Any single tool definition in the request's `tools` parameter can carry them, and because they are optional, a definition may leave them out. They are part of the set of optional tool definition properties and are not the complete list.